**Q: Curious how reliable the cache keep-alive trick was in Anthropic's Claude Fable 5.2 testing. Did misses show up in the bill?**

Misses were rare, and they did show. The test sent 886 keep-alive requests, each a `max_tokens: 0` resend of the unchanged prefix meant to keep the 5-minute prompt cache warm. Three timed out, all in sessions with 45-minute pauses, using a client that waited 30 seconds and did not retry.

After each timeout the cache expired, and the following keep-alive request had to write the prefix again. Two sessions were affected. With them counted, keep-alive averaged $0.73 USD per 5-issue session on Claude Fable 5.2, which was $0.20 USD more than the 1-hour cache.